**Q: What does `ScopeID` do on the C# files listing? It's in a Managed Agents sample I inherited, with no comment next to it.**

It narrows the listing to a single session. With `ScopeID = session.ID`, `client.Beta.Files.List` returns the files of that one Claude Managed Agents session, which covers whatever the agent wrote to `/mnt/session/outputs/`.

```csharp
var files = await client.Beta.Files.List(new()
{
    ScopeID = session.ID,
    Betas = ["managed-agents-2026-04-01"],
});
```

The two properties travel together. `ScopeID` needs the `managed-agents-2026-04-01` beta value, so any call that sets the scope has to pass `Betas` as well. If you copy the pattern into another part of your code, copy both lines.